`/new-sdk-app`, the command in Anthropic's agent-sdk-dev plugin that sets up Claude Agent SDK applications, instructs Claude to gather requirements one question at a time, waiting for the user's response before moving on. The stated reason is that this makes it easier for the user to respond. The five questions follow a fixed order: language (TypeScript or Python), project name, agent type, starting point and tooling choice. Any question the user has already answered through arguments is skipped.